# Runbook: new memories fail to save in a Managed Agents memory store

This runbook covers memory stores in Claude Managed Agents (beta), where agents keep information between sessions.

## Recognize the condition

A store holds at most 10,000 memories. Once it is full, creating another fails by both routes: direct `POST /v1/memory_stores/{memory_store_id}/memories` calls, and the agent's file writes to unmapped paths. Reading and editing memories that already exist keeps working. If updates succeed while creates fail, check whether the store has reached the limit.

## Pick a remedy

1. **Prune.** Stale or redundant memories can be removed with `DELETE /v1/memory_stores/{memory_store_id}/memories/{memory_id}`. From the CLI, use `ant beta:memory-stores:memories delete`. In the Python SDK, where `client` is the API client, `store` is the store and `mem` is the memory to drop:

   ```python
   client.beta.memory_stores.memories.delete(
       mem.id,
       memory_store_id=store.id,
   )
   ```

2. **Condense.** For content that is useful but scattered across many fragments, run a dreaming session. It consolidates the material into a separate, new output store and leaves the original unmodified, so the original is still full afterward. Move your sessions to the output store, and then archive or delete the old one.

3. **Start a fresh store.** If the store has outgrown its useful scope, attach a new store to receive new content and attach the original with `read_only` access. The agent reads from the pair and writes only to the new one.

## Prevent a repeat

Pruning and condensing work best as routine maintenance. Schedule them before the count gets near 10,000, so sessions never reach the point where new memories can't be saved.